Turning the contents of a deal's virtual data room (VDR) into a list of issues, filtered by a legal team's own categories and materiality thresholds and written the way that team writes its memos, is the job of one skill in Anthropic's claude-for-legal GitHub repository. That skill sits in the corporate-legal plugin and is named diligence-issue-extraction. A lawyer invokes it by typing `/diligence-issue-extraction` followed by a VDR folder path or the name of a diligence category.